**Q: What protects the CI jobs that call Claude in claude-agent-sdk-typescript?**

In the anthropics/claude-agent-sdk-typescript repository, GitHub Actions workflow jobs that call Claude run with three protections:

1. An egress-firewall runner, `ubuntu-24.04-firewall`, which is a GitHub-hosted runner that filters the job's outbound network traffic.
2. A network allow list, `.github/egress-firewall.yaml`, which names the hosts those jobs may reach besides any that GitHub's firewall allows by default.
3. Auto permission mode, which every step running the Claude Code action sets by passing `--permission-mode auto` in `claude_args`.

The repository's CLAUDE.md, written for Claude Code and other coding agents, tells them to keep all three protections whenever they add or edit a workflow.